A Python script that drafts grant proposals with Claude Sonnet 5.5 raises `ValueError` after its author sets `max_tokens` to 30,000 without streaming. A colleague's Java service sends the same request with no such complaint.

The refusal comes from the SDK; the Claude API has no rule against it. Five SDKs decline a non-streaming request above 21,333 tokens: Python raises `ValueError`, TypeScript raises `AnthropicError`, Ruby raises `ArgumentError`, Go returns an error (its field is `MaxTokens`), and Rust gives an error.

The C#, Java and PHP SDKs and the CLI never refuse for the listed Claude models. They raise nothing up front, and the request runs until its timeout.

The Python author can stream the request and collect one complete message from the stream, or keep `max_tokens` at 21,333 or below.